# Questions about background work and transcript signals in Claude Code 2.1.326

The answers below cover improvements released in Claude Code 2.1.326 on November 16, 2026.

**My session is waiting on a background command. Will its status say "done"?**
That was the earlier behavior. Program Status Protocol (OSC 7501) reports were changed so that a session waiting on background commands, monitors or MCP tasks shows as working. The reports also began listing those three kinds of work.

**A Monitor watch expired without a single event. Does Claude learn anything from it?**
It does when the watch's command wrote to stderr. In that case 2.1.326 had Monitor tell Claude that this happened and name the file that holds the output.

**On Linux, one sandboxed command started a server and another command could not reach it. Why?**
A server is reachable only from the command that started it. The release added this explanation to Claude's sandbox instructions on Linux.

**What do red and yellow hook entries in the transcript mean?**
The display of hook failures, blocks and timeouts was improved in this version:

| What happened | Color after 2.1.326 |
|---|---|
| A hook failed | Red (formerly grey) |
| A hook stopped Claude | Yellow |

The reason was added underneath these entries, so the transcript itself explains the failure or the stop.

**How do I know whether I have these changes?**
Run `claude --version` and compare the result with 2.1.326.